A remote MCP server whose tools need a longer or shorter wait than other servers can have its own limit in Claude Desktop on 3P. The accepted range is 5 to 3600 seconds, whole numbers only, so values such as 2, 4000 or 30.5 are ignored. The limit covers a single tool call and substitutes for `mcpToolTimeoutSec` on Claude's calls to that one server. Administrators set it with `toolTimeoutSec` in the server's `managedMcpServers` entry, and an entry without it falls back to the MCP tool call timeout.

```json
"toolTimeoutSec": 120
```